Claude.ai connectors carry over to the Claude for PowerPoint add-in. A connector is an integration with a tool such as Google Drive, Notion or Confluence that lets Claude read from and write to that platform directly. Any connector that a user has set up in Claude.ai is also available when that user works with Claude inside a PowerPoint deck.